A brewery's inventory agent already reads and edits stock files on an on-site server. The developer now wants it to query the tank sensors through a function of her own, and she sees no obvious place to plug it in. Her setup is a self-hosted Managed Agents (beta) environment served by `EnvironmentWorker`, the SDK loop that polls for work and executes tools. That worker runs the built-in toolset by default.

Adding or replacing tools means going one level down. Build an `AgentToolContext(workdir=, client=, session_id=)`, the context object for the tools. Give it to `beta_agent_toolset(env)` in Python or `betaAgentToolset(env)` in TypeScript, and pass the resulting tools to the lower-level `tool_runner()`. That is where the sensor tool can be added or a built-in tool swapped out. The `ant` CLI worker cannot do this, because its toolset is fixed.